**How a `self` entry reads back**

`{"type": "self"}` is the entry with which a Claude Managed Agents agent (beta) names itself in `subagents.predefined_agents` or `workflows.predefined_agents`, the lists of agents it may delegate to or use in workflow runs.

```json
"workflows": {
  "type": "enabled",
  "predefined_agents": [{ "type": "self" }]
}
```

On reading the agent back, the entry appears as that agent's own `id` and `version`. Other agents can't list it in either place, because an agent with `multiagent` set is barred from another agent's lists. The enclosing `multiagent_20261001` type is unavailable on Amazon Bedrock.